**Pass@10 rising from about 87% to about 95%**

Across 248 test queries over 9 codebases, Pass@10 climbed from roughly 87% to roughly 95%. Pass@10 measures whether a query's designated "golden chunk" appears in the first 10 retrieved documents. The codebases had been chunked in advance by basic character splitting, and the figures belong to that dataset. Anthropic's Claude Cookbook guide on contextual retrieval, published September 13, 2024, credited the gain to enriching chunks with relevant context before embedding them, a technique called Contextual Embeddings.